A two-person team is building a language-practice app for iPhone and Mac. Their prototype sends every learner message through a tiny relay server whose only job is to pass text to Claude, and they would like the app to make the call itself.

App Attest is the Claude API authentication method made for this. It lets an iOS or macOS app call Claude straight from the device. The app receives a short-lived access token for one workspace in the team's Claude Console organization, which means there is no key to create, copy, or rotate.

The team has to register the app first, and Anthropic's guide "App Attest for iOS and macOS apps" covers registration. They should also check the method's reach against their feature list: App Attest gives access to Messages and token counting in one workspace.